Three volunteers maintain a garden-planning assistant on the Claude API, and they disagree about whether their prompt-caching test passed. One says the second call felt faster, another compares output lengths, and the third points at the first call's numbers.

A cache probe, a scratch script that sends one representative request twice with identical bytes, has a single pass/fail signal: `cache_read_input_tokens` on the second request. If it is zero, nothing was read from the cache and the script exits with a non-zero status. In Python, with `second_usage` holding the second response's usage values as a dictionary:

```python
import sys

if second_usage["cache_read_input_tokens"] == 0:
    sys.exit(1)
```

The other meters (`input_tokens`, `cache_creation_input_tokens`, `output_tokens`) are still printed for both requests, but they do not decide the exit status.